**Matching Claude batch responses to their requests in Python**

Position is an unreliable way to pair Claude Batch API responses with inputs. When the Claude Cookbook's cost optimization guide of August 9, 2026 submitted claims CLM-001 through CLM-010, CLM-005 came back first and CLM-003 last. Key each response by its `custom_id`, the label given at submission, and use only items whose `result.type` is `"succeeded"`; for those, `result.message` holds the response. The Anthropic Python SDK supplies the items through `client.messages.batches.results`.

```python
import anthropic

client = anthropic.Anthropic()

def collect(batch_id):
    messages = {}
    for res in client.messages.batches.results(batch_id):
        if res.result.type == "succeeded":
            messages[res.custom_id] = res.result.message
    return messages
```